# Date functions compared: BigQuery, Snowflake, PostgreSQL/Redshift, Databricks and MySQL

The SQL dialect reference of the data-context-extractor skill, part of the data plugin in Anthropic's knowledge-work-plugins repository, gives three date operations for each dialect. Truncation reduces a date to the start of a period, here a month. Subtraction moves a date back one day. The difference counts the days between a start date and an end date.

| Dialect | Truncate to month | Subtract one day | Days between |
|---|---|---|---|
| BigQuery | `DATE_TRUNC(date_col, MONTH)` | `DATE_SUB(date_col, INTERVAL 1 DAY)` | `DATE_DIFF(end_date, start_date, DAY)` |
| Snowflake | `DATE_TRUNC('MONTH', date_col)` | `DATEADD(DAY, -1, date_col)` | `DATEDIFF(DAY, start_date, end_date)` |
| PostgreSQL/Redshift | `DATE_TRUNC('month', date_col)` | `date_col - INTERVAL '1 day'` | `DATE_PART('day', end_date - start_date)` |
| Databricks/Spark SQL | `DATE_TRUNC('MONTH', date_col)` | `DATE_SUB(date_col, 1)` | `DATEDIFF(end_date, start_date)` |
| MySQL | `DATE_FORMAT(date_col, '%Y-%m-01')` | `DATE_SUB(date_col, INTERVAL 1 DAY)` | `DATEDIFF(end_date, start_date)` |

Argument order separates dialects that share a function name. BigQuery's `DATE_TRUNC` takes the column first, while Snowflake, Databricks and PostgreSQL/Redshift put a quoted unit first. For MySQL the reference truncates with `DATE_FORMAT` instead. `DATEDIFF` in Snowflake starts with the unit and places the start date before the end date; in Databricks and MySQL it takes two arguments, end date first. `DATE_SUB` uses an `INTERVAL` in BigQuery and MySQL but a plain number in Databricks, and Snowflake subtracts by adding `-1`.

Reading the clock is more uniform in the four dialects that the reference's table of common patterns covers. BigQuery, Snowflake and Databricks call `CURRENT_DATE()` and `CURRENT_TIMESTAMP()`. PostgreSQL writes `CURRENT_DATE` with no parentheses and uses `NOW()` for the timestamp. Those four also agree on `CONCAT()` or `||` for joining strings, on `COALESCE()`, on `CASE WHEN` and on `COUNT(DISTINCT x)`.